**`environmentVariables` in a generated `server.json`**

`environmentVariables` is an array that can appear inside the package entry of the `server.json` template created by `mcp-publisher init`, the command that starts a Model Context Protocol (MCP) server's metadata for the MCP Registry (in preview). The template's item is named `YOUR_API_KEY`:

```json
"environmentVariables": [
  {
    "description": "Your API key for the service",
    "isRequired": true,
    "format": "string",
    "isSecret": true,
    "name": "YOUR_API_KEY"
  }
]
```

In the example of publishing the weather server `io.github.my-username/weather`, this whole array is removed while editing the file.